**Incident review: contract summaries that ended mid-sentence**

*What happened.* A summarization service on the Claude API, running Claude Haiku 4.5 with its 200k-token context window, began returning unfinished summaries. None of the affected requests failed, so error monitoring stayed quiet.

*The numbers.* One affected request had about 190,000 input tokens and `max_tokens` set to 16,000. Together these come to 206,000, more than the window holds. Claude 4.5 models and newer accept such a request, and output stops if it runs into the limit. The response said so:

```json
"stop_reason": "model_context_window_exceeded"
```

The service never read that field.

*Why we expected an error.* Two overflow situations had been confused. A prompt that is larger than the window before any output is written gets a 400 `invalid_request_error` ("prompt is too long"), whatever the model. A prompt that fits, but leaves less room than `max_tokens` asks for, is handled by generation: models before Claude 4.5 return a validation error by default, and Claude 4.5 models and newer go ahead. The earlier models produce this stop reason only with the `model-context-window-exceeded-2025-08-26` beta header.

*Contributing cause.* A large reference library sat in a cached prompt prefix, and our size estimate left it out. Prompt caching alters the price of those tokens. They take up as much of the context window as uncached tokens do.

*Actions.*

1. Treat `model_context_window_exceeded` as a sign that the summary was cut off at the window limit.
2. Run each request through the token counting API before sending it, to estimate its token usage.
3. Include the cached prefix when comparing that estimate with the window size.